A yoga studio owner lists her regular expenses by pulling every QuickBooks item marked as recurring. The total seems low, and she notices that her rent is missing.

The cash-flow-snapshot skill in Anthropic's Small Business plugin covers this trap in its `gotchas.md` file. According to the file, pulling only line items labeled "recurring" in QuickBooks misses fixed costs, because many small and medium businesses don't tag fixed costs consistently. Rent, for example, may appear as a one-off vendor bill each month, which hides it among accounts payable (AP) entries, the bills that a business owes.

The skill has Claude look at the pattern of bills instead of the label. AP entries that appear in 3+ consecutive months with the same vendor and a similar amount (±10%) are treated as recurring fixed costs.